Claude in Chrome, used from Claude Code in VS Code, changed in version 2.1.349. When it's enabled by default, it now follows the session's permission mode. The practical result is that auto mode and bypass mode no longer ask before browser actions. The changelog lists this among the VS Code items for that release.